# Decision Guide: List or Retrieve a Managed Agents Session on Amazon Bedrock

The beta Claude Managed Agents API for Amazon Bedrock offers two ways to read session data. `GET /anthropic/v1/sessions` lists sessions, on the same path where a POST creates one. `GET /anthropic/v1/sessions/{session_id}` retrieves a single session. The list returns `BetaManagedAgentsBedrockSessionListItem` objects, which hold fewer fields than a retrieved session.

**The list is enough when you need:**

- **The agent's identity.** `BetaManagedAgentsBedrockSessionListItemAgent` has exactly two fields. `id` is a string that uniquely identifies the agent, and `version` is a number in int32 format giving the version of the agent the session was created from.
- **Input and output token counts.** `BetaManagedAgentsBedrockSessionListItemUsage` gives cumulative token usage for the session, limited to those two counts.
- **The session's memory stores.** These are the only resources a list shows, and each appears as its type tag and two IDs.

**Retrieve the session by its `id` when you need:**

- The full `agent` definition.
- Any token count other than input and output.
- `metadata` or `stats`.
- Every resource in full, including those that are not memory stores.

Consider a report that totals output tokens for each agent version. The list supplies the agent `id`, the `version` and the output count, so no per-session retrieval is required. A report that groups sessions by a value in `metadata` is different: that field is absent from list items, so each session has to be retrieved.